`ant profile activate <profile>` is the step that stops a privileged profile from staying active after a login with Anthropic's `ant` CLI for the Claude API. Before logging in, run `ant profile list` and note the entry marked `*`. Activate that entry afterwards, or another listed profile if none was marked or the privileged one was.

```sh
ant profile list
ant profile activate <profile>
```

Only when no other profile exists, run `env -u ANTHROPIC_BASE_URL ant auth logout --all`. It removes every profile and credential.